When a case memo covers several legal issues, the notes on what still has to be researched end up spread across each issue's Rule part. To give the student one list to work through systematically, with `/research-start` available for every item, the `/legal-clinic:memo` template pulls all `RESEARCH NEEDED` blocks together after Open Questions. That list is called the Research gaps summary, in the legal-clinic plugin of Anthropic's claude-for-legal GitHub repository.